**Q: I keep hitting different MCP problems in my Claude Code plugin. Sometimes it won't connect, sometimes tools vanish, sometimes login fails. What do I check for each?**

The plugin-dev mcp-integration skill lists fixes for all three common MCP (Model Context Protocol) issues.

If the server isn't connecting, check that the URL is correct, verify the server is running (for stdio servers, which are local processes), check network connectivity, and review the authentication configuration.

If tools aren't available, verify the server connected successfully, check that tool names match exactly, run `/mcp` to see the available tools, and restart Claude Code after config changes.

If authentication is failing, clear cached auth tokens, re-authenticate, check token scopes and permissions, and verify that the environment variables are set.